The SaaS Rule of 40 and the SaaS Magic Number are two benchmarks used in the `unit-economics` skill of Anthropic's private-equity plugin (anthropics/financial-services). The Rule of 40 is met when growth rate plus EBITDA margin exceeds 40%. The Magic Number is net new annual recurring revenue (ARR) divided by the prior period's sales and marketing spend, with a benchmark above 0.75x. Both appear in the skill's benchmarking step, where a target's unit economics are compared to relevant benchmarks.